Codename goose, Block's AI agent powered by Claude in Databricks, handles SQL on behalf of employees who cannot write it. According to Anthropic's Block case study, which names Claude 3.5 Sonnet and Claude 3.7 Sonnet as the models Block used, the model writes the SQL, sends it to the data endpoint and brings back insights. Product teams and non-technical employees can therefore answer data questions without waiting for data scientists.